Right after a developer added logging for declined requests, her event-planning agent's listener began crashing on ordinary, successful turns. The agent runs on Managed Agents, and the failing Python line reads the parsed `session.status_idle` event like this:

```python
kind = event["stop_details"]["type"]
```

`stop_details` describes a streaming refusal, a turn that a safety classifier stopped. On every turn that wasn't refused, it is `null`, which explains the crash. A non-null value shows up only on refused turns, but the reverse doesn't hold: some refused turns have `null` there too. The listener needs a guard, plus a look at `stop_reason.type`:

```python
details = event.get("stop_details")
refused = event["stop_reason"]["type"] == "refusal" or (
    details is not None and details["type"] == "refusal"
)
```

Managed Agents support for streaming refusals is in beta, covers all models, and is listed for the Claude API and Claude Platform on AWS.